A marker of the form "— pending [connector/documents]" in an advisor's estate brief means the data was unavailable and no guess was substituted. It can stand in for the contents of an estate plan, a document's signed status, an account's real titling or beneficiary, the figures on a prior year's return, or the events of an earlier meeting. Making up any of these is prohibited by the instructions Claude receives from the estate-and-tax-brief skill in Anthropic's Claude for Financial Advisors plugin.